**Customizing the design of a Claude artifact**

The styling of an artifact, such as an interactive debate simulator that Claude builds, can be customized through the conversation. A person can tell Claude about their favorite brands, design works or aesthetic preferences. Another option is to paste in code snippets from designs they like. Either kind of input helps give the artifact unique styling.